Stopping autoscaled servers on Kubernetes, whether to upgrade, roll back or restore self-hosted Claude Managed Agents, changes what it takes to get them running again. The normal deployment step finishes with the replica count still at zero. The remedy is to issue the server's `helm upgrade` command twice in a row, turning autoscaling off with two fixed replicas in the first run and turning it back on in the second.